The admin organization role is required to manage MCP tunnels in the Claude Console. Members with the developer organization role can view tunnels there without being able to change them. What appears on screen is filtered by workspace: the Console's **MCP tunnels** list shows tunnels in the current workspace only, and so does the MCP server picker for Claude Managed Agents.